**A 400 error on the first call of the replacement conversation**

At a property management company, a tenant-help bot stores chats as message threads on the Claude API. After threshold compaction (beta) produced a summary, a separate helper function built the create request for the new thread. It copied the `compaction` block, `system` and `tools`, but left out `context_management`, and the API answered with a 400 error.

Any request on such a thread that contains a `compaction` block must also send the `compact_20260112` edit. Threads accept the edit in one form only: `pause_after_compaction` set to `true` and no `instructions`, with `trigger` optional. The helper needs this field:

```json
"context_management": {
  "edits": [{ "type": "compact_20260112", "pause_after_compaction": true }]
}
```

It also sends the beta headers `message-threads-2026-08-12` and `compact-2026-01-12`. This form is available on the Claude API, Claude Platform on AWS, and Claude in Microsoft Foundry.